**Phone verification steps in compliance activities**

Two moments of phone verification are logged by Anthropic's Compliance API: a user asks for a code, and a user passes the check with it. Each moment has its own type in the list returned by `GET /v1/compliance/activities`. A successful verification is labeled `phone_code_verified`. The request for the code is labeled `phone_code_sent`, which shows only that a code was requested and says nothing about whether it was verified.